At a travel booking company, the engineer who writes a new instruction folder for the Claude-based support agent also approves it and ships it the same afternoon. The engineering manager suspects this is too loose but isn't sure what approval should involve.

The folders are Agent Skills, and the "create and review" step of their enterprise lifecycle sets out what to require. The author should follow Skill authoring best practices. A security review should be done with the review checklist, which includes reading all directory content, running scripts in a sandboxed environment, and checking for hardcoded credentials. An evaluation suite, meaning 3–5 representative test queries, is required before approval.

There should also be separation of duties: Skill authors should not be their own reviewers. The manager can assign a second engineer to review the refund Skill while its author supplies the evaluation suite.